**Q: My `double_click` implementation hangs. Inside it I build a click call and pass it to `this.toolResult(...)` so I can reuse my `left_click` code. Why does it never return?**

It is waiting on itself. In an Anthropic TypeScript SDK driver for the beta browser toolset (`browser_toolset_20260801`), calling `run` or `toolResult` from inside a member (one of the action methods on your `BetaAbstractBrowserToolset20260801` subclass) would wait on the call that is already executing.

To reuse another member, call its method directly. From `double_click`, that means invoking `this.left_click` with the `ctx` you received and an input typed as `BetaBrowserLeftClickInput`. Keep `toolResult` for code outside the driver's members, such as a manual loop that answers the browser `tool_use` blocks in a reply.